Global search in the Canopy build plan, from Anthropic's archived repository anthropics/riv2025-long-horizon-coding-agent-demo, is a modal opened with Cmd+K in the JIRA-like Canopy app. It searches as the user types, debounced by 200ms, groups results into Issues, Projects and People, and highlights the matched text. An advanced search adds an input for JQL-like queries (a structured filter language), a syntax help tooltip, the ability to save a query as a filter, and a list of recent searches.